Hana just opened a pottery studio and has never written down how her business should sound. She wants feedback on her homepage but suspects that a tool checking copy against brand rules is useless to someone without any.

The `brand-review` skill in Anthropic's Marketing plugin handles both cases. If a brand style guide is configured in local settings, the skill tells Claude to use it automatically. If none is configured, it tells Claude to ask: "Do you have a brand style guide or voice guidelines I should review against? You can paste them, share a file, or describe your brand voice. Otherwise, I'll do a general review for clarity, consistency, and professionalism." Hana can describe her studio's voice in a few sentences, or skip that and take the general review.